Invoice processing, matching of accounts payable and receivable (AP/AR), expense categorization, contract abstraction across vendor agreements, leases and customer MSAs, and month-end close tasks like reconciliations, flux commentary and lender reporting first drafts are all back-office work, the category called usually the fastest to pilot. Claude looks for these patterns while picking the top 2-3 AI leverage points per portfolio company under `ai-readiness`, a private-equity skill in Anthropic's anthropics/financial-services repository.